An HR lead learns that the one employee who knows how the brand rules and booking procedures really work is going on extended leave. She wants that know-how to stay usable while he is away.

YMCA South Australia addressed this with custom skills for Claude. Its case study reports that it built more than 20 of them, encoding organizational knowledge, brand standards and operational procedures, and calls the use case institutional knowledge capture. The knowledge is now documented, consistent and accessible, where it used to rely on individual staff members. When someone goes on leave or moves roles, the skills provide continuity. Building them was part of the ongoing infrastructure work that followed the organizational rollout of Claude for Nonprofits.